An Owner who wants to know how many security controls passed for Claude Code, separately from those for Cowork, chats, or Org, can read a distinct count for each of those four groups. Both Organization settings and settings handled through device management or Claude Code managed settings fall within every group. These control groups are how Claude Enterprise arranges results in the security center, its page in Organization settings.